**What exactly is allowed in the body of `POST /v1/organizations/plugins/{plugin_id}` in the Claude Enterprise Plugins API? I keep getting different 4xx codes.**

One field, `served_version_id`, which is required and is the only thing you can update:

```json
{"served_version_id": "pluginver_01Jd5sK2nQ8wE4rT6yU1iO3p"}
```

These status codes point to different mistakes:

- `400`: the field is missing or `null`, the body has any other field, or the value is `latest` or lacks the `pluginver_` prefix.
- `404`: the ID is not a version of that plugin. Take IDs from `GET /v1/organizations/plugins/{plugin_id}/versions`.
- `403`: the plugin is member-owned. Only organization-owned plugins can have their served version changed.

A `400` with `scan_failed` is a separate case, where content scanning blocks a version members cannot be served.